An IT administrator supports a data team that reaches Claude Code through Amazon Bedrock. The analysts run VS Code extension 2.1.301, newer than the 2.1.299 release where the chat panel began drawing for mods, yet the team's mod draws nothing in their editor.

The cause is the combination of version and session type. A Claude Code VS Code extension older than 2.1.304 draws nothing for mods when the session doesn't fetch feature flags. Sessions on Amazon Bedrock, Google Cloud's Agent Platform and Microsoft Foundry skip that fetch, and so do some others, such as a Claude apps gateway session.

He has two fixes to offer. The analysts can update the extension to 2.1.304 or later in VS Code's Extensions view, or they can open VS Code's integrated terminal and start Claude Code there instead:

```bash
claude
```